A product counsel has just spent several minutes answering setup questions about her company and wants to know where those answers went, and whether she can look at them herself. She was using the cold-start-interview skill, the setup interview of the product-legal plugin in Anthropic's claude-for-legal GitHub repository. The skill writes her answers into a document titled "Product Counsel Practice Profile," stored here:

```
~/.claude/plugins/config/claude-for-legal/product-legal/CLAUDE.md
```

It is a plain-text file that she can open, read and edit directly. The template has eleven sections: Who we are, Who's using this, Available integrations, Outputs, Launch review process, Review framework, Risk calibration, Marketing claims, Escalation, Connected systems and Seed reviews. The risk calibration table recorded there is the one that every other skill in the plugin reads.